# Comparison: Zoom Video SDK Unity Wrapper and the Native SDKs

The partner-built Zoom plugin for Claude, published in the anthropics/knowledge-work-plugins repository, keeps a reference on Unity versioning and compatibility within its video-sdk skill. It sets the Unity wrapper of the Zoom Video SDK against the native SDKs on four points.

**Versioning.** Native releases for Android, iOS and macOS have their SDK version streams, and the Unity wrapper does not follow them. The plugin describes the wrapper's versioning as independent.

**Release level.** On the native side the reference names the 2.5.0 package family, and on the Unity side the release `0.0.2-beta`. It lists this gap as drift to watch and judges the wrapper to be substantially behind the native packages.

**Feature coverage.** The feature surface is the set of capabilities that a package exposes. Measured against the native SDKs, the wrapper's surface should be treated as potentially partial, in the plugin's wording. This is a caution about what might be absent, and the reference names no specific missing feature.

**Documentation and names.** A feature name or a piece of documentation in a native platform reference may differ from its counterpart for the wrapper. The warning covers "some docs and feature names", and it says that they may differ, without claiming that all of them do.

For a Unity project, the Zoom plugin gives one working instruction alongside these cautions: before implementation, validate every API or event to be used against the wrapper's reference docs.